**I've mashed `Shift+Tab` in Claude Code a dozen times and never land on "don't ask". Doesn't it rotate through every mode?**

It doesn't. `dontAsk` is never part of the CLI's `Shift+Tab` cycle, so set it with the flag:

```bash
claude --permission-mode dontAsk
```

Other modes join conditionally. `auto` shows up when auto mode is available to the session, and cycling onto it switches immediately, with no confirmation prompt. `bypassPermissions` appears only if you enabled it at startup.

Those two sit at the end of the cycle, `bypassPermissions` first and `auto` after it. With both enabled, you therefore pass through `bypassPermissions`, which runs nearly everything without asking, on your way to `auto`.